A developer who needs to get API access, send a request and carry on a multi-turn conversation with Claude will find lessons on each of these in the Claude Academy course Claude with Amazon Bedrock. The same group of lessons goes on to system prompts, temperature, streaming, controlling model output and structured data. All eight topics belong to the section named "Working with the API".